Twenty-four to 48 hours after a company releases earnings is the window for publishing the update report. Within that report, every data point should belong to the most recent quarter, and the consensus figures used for comparison must date from before the release, not after it. These three conditions are the Timeliness checks in Step 15 of the earnings-analysis skill, part of the earnings-reviewer agent plugin in Anthropic's anthropics/financial-services repository.